**Finding gaps early and knowing where to start a review**

Reviewers of SOX controls documentation drafted in Claude Cowork have two questions: where the process lacks a control, and which parts of the draft deserve attention first. For the review order, the prompt can include "flag anything you're not confident about." For gaps, which are easiest to fix while the process is still being documented, the phrase to include is "flag any step where a control looks missing."